**Q: One of my local MCP servers really does need outbound access, so blocking the network isn't an option. How do I keep it from talking to just anyone?**

Filter its egress, meaning its outbound traffic. Put the Model Context Protocol (MCP) server behind an outbound-filtering firewall or an egress proxy with a domain allowlist. Either one restricts it to its expected destinations and logs attempts that fall outside the list. For tighter control, use a proxy to give every server an allowlist of its own, and set up alerts for any destination not on it. Unexpected egress is often the first observable sign that something has gone wrong.